**Bash commands with rare syntax in SDK apps and the GitHub Action**

Bash handling in SDK apps and the GitHub Action became stricter in Claude Code 2.1.359 (January 5, 2027). Outside auto mode, a command that contains rare syntax began going to `canUseTool` or being denied. A matching allow rule did not exempt the command. One example of such syntax is:

```
{{json .State}}
```